Two weeks after launch, a museum's audio-guide team learns that a scheduled agent run never started its session. The developer ticks the failure notification in the Console that day and expects the earlier failure to be delivered. The endpoint stays quiet.

Claude Managed Agents webhooks are never backfilled. An event reaches only the endpoints subscribed to its `data.type` at the moment it is emitted. A `deployment_run.failed` event emitted while nothing was subscribed is never delivered, and subscribing afterward covers future events only. Disabled periods work alike: whatever was emitted while an endpoint was disabled is not replayed once it is enabled again.

Subscriptions are set per event type under Manage -> Webhooks in the Console, as there is no programmatic endpoint-management API yet. The team should select each type before it is needed. For the past failure, fetching the deployment run gives its `error.type` and `error.message`.